Maribel runs a six-person landscaping company and is about to try for her first city contract. Before she starts, she wants to know which mistakes sink small bidders most often.

Anthropic's small-business plugin includes a skill for this work called grant-rfp-writer, where RFP stands for request for proposals. The plugin lives in the anthropics/knowledge-work-plugins repository on GitHub, and the skill carries a reference file at `small-business/skills/grant-rfp-writer/reference/gotchas.md`. That file lists failure modes in grant and RFP writing that "waste an evening, lose a winnable bid, or put the organization at legal risk." Each entry explains why the mistake matters and then pairs a bad example with a good one.

To get the plugin in Claude Code, Maribel runs:

```bash
claude plugin marketplace add anthropics/knowledge-work-plugins
claude plugin install small-business@knowledge-work-plugins
```